MedDRA, the Medical Dictionary for Regulatory Activities, is the coding dictionary that Anthropic's clinical-trial-protocol skill specifies for all adverse events. The protocol must state which MedDRA version is used, and the skill gives 25.1 only as an example. Every event is assigned a Lowest Level Term (LLT) and a Preferred Term (PT), and a System Organ Class (SOC) is assigned for analysis.